**Q: I'm about to run the setup for the privacy-legal plugin. What's the first thing it says once the interview starts?**

The `cold-start-interview` skill, part of the privacy-legal plugin in Anthropic's claude-for-legal GitHub repository, gives Claude a scripted opening. Claude says it will help with DPAs (data processing agreements), DSARs (data subject access requests) and PIAs (privacy impact assessments), and with "keeping an eye on when the regs move under you." It then explains that this work comes after a short interview: "Before I do any of that, I need to know what kind of privacy shop this is. Ten minutes." The interview is started with:

```
/privacy-legal:cold-start-interview
```